The chat Files resource of the Claude Compliance API consists of three endpoints, each addressed by a `claude_file_id` path parameter:

```
GET    /v1/compliance/apps/chats/files/{claude_file_id}
DELETE /v1/compliance/apps/chats/files/{claude_file_id}
GET    /v1/compliance/apps/chats/files/{claude_file_id}/content
```

The first returns a file's metadata, the second permanently deletes the file, and the third downloads the file's binary content. The metadata and delete operations share one path and differ only in HTTP method, while the download adds a `/content` suffix.